`conflicting_memory_id` is included in the `409` error (`memory_path_conflict_error`) that the Claude API returns when `memory_stores.memories.create` targets a path that already holds a memory. The create call never overwrites. In a Claude Managed Agents memory store (public beta), where each memory is a text file at a path, changing existing content belongs to `memories.update`, which takes the memory's ID. In this Python example, `memory_id` is the ID of the memory to change:

```python
client.beta.memory_stores.memories.update(
    memory_id,
    memory_store_id=store.id,
    content="All reports use GAAP formatting.",
)
```